Grepping a saved event log for the agent's plan turned up nothing for Priya, who builds a parts-catalogue cleaner for bicycle shops. Her agent had divided the listings among helpers, and she assumed its plan was stored somewhere she could fetch.

Her job uses dynamic workflows in Claude Managed Agents (beta): the agent writes a workflow and starts a run that handles work with many pieces. The API exposes that workflow on no stream and no endpoint, so further searching won't find it.

She can still read the names and descriptions of the run and its phases in `workflow_run.created`. She can also read each thread's first input and, for agents the workflow defined, their `system` prompt. For the workflow text, she has to ask the agent once the work is done. That takes a paid turn and yields the agent's own copy, not a record.